**User profiles and what linking leaves unchanged**

A user profile lives in the developer's Claude organization and stands for one customer. In the Python SDK, creating one looks like this:

```python
client = anthropic.Anthropic()

profile = client.user_profiles.create(
    name="Example Customer Inc.",
    external_user_details={"reference_id": "cust_2abc3def"},
)

print(profile.id)
```

Linked billing (beta, Claude API) connects a profile to the customer's Claude organization. A profile that already exists can be linked, provided it isn't archived. Its ID and its usage history stay the same after linking.